By default, a tool in a Claude API request is called by the model directly, through a `tool_use` block. That default corresponds to the caller value `"direct"`, which applies whenever a definition has no `allowed_callers` array. A second kind of caller is code executing in the code execution tool's sandbox, version `code_execution_20260120` or later, and it is named by the value `"code_execution_20260120"`. Either value, or the two together, can go in `allowed_callers`. Writing out the default explicitly looks like this:

```json
"allowed_callers": ["direct"]
```